A wedding-planning assistant loads the guest list once with its `get_guest_list` tool, then runs dozens of venue and caterer searches. Since old tool output is trimmed automatically, the developer re-fetches the guest list every few turns so that it stays in view.

The workaround can be replaced with `exclude_tools`, an option of tool result clearing (`clear_tool_uses_20250919`) in the Claude API's context editing beta (header `context-management-2025-06-27`). It takes a list of tool names, and both the tool uses and the results of those tools are never cleared. By default the list is unset, so no tool is protected by name.

```python
context_management={
    "edits": [
        {
            "type": "clear_tool_uses_20250919",
            "exclude_tools": ["get_guest_list"],
        }
    ]
}
```

Venue and caterer searches remain eligible for clearing. The cost of the exclusion is that the guest list keeps taking up context for the rest of the conversation.